**Why one tool call shows up as two exchanges**

A developer who inspects the traffic of a Claude application may expect one tool call to match one request. Anthropic's worked example shows a different count: behind its one tool call, the application sends a pair of requests and receives a pair of responses. To study what each field in those four messages holds, the developer can follow the Claude Platform thinking example called "Reading the requests of a Messages API tool loop."